**Odd one: the agent downloaded a GitHub release, but I never allowed GitHub. I only turned on package managers. Bug?**

That's expected. In a Claude Managed Agents cloud environment (beta) with `limited` networking, `allow_package_managers` opens code hosts along with package registries. The code hosts are `github.com`, `api.github.com`, `codeload.github.com`, `raw.githubusercontent.com`, `objects.githubusercontent.com`, `release-assets.githubusercontent.com`, `gitlab.com` and `bitbucket.org`, all reachable in addition to whatever is in `allowed_hosts`. Anthropic maintains this list and can change it. The Java and PHP SDKs call the flag `allowPackageManagers`, and C# and Go call it `AllowPackageManagers`.

Factor those hosts into your risk review. When the agent handles untrusted input, a successful prompt injection (instructions planted in content that the agent reads) could use one of them to copy files out of the sandbox.